**Q: I'm new to Claude Code and mostly use it in VS Code. Will it tell me if a conversation didn't save properly, or if old messages are missing when I come back?**

Claude Code 2.1.332 added a message for each case, in VS Code and in the Code tab of the Desktop app. The first is a warning that appears when part of a session couldn't be saved, and it says how to save it with the `/compact` command. The second is a notice that appears when you resume a session and its earlier messages weren't loaded. The terminal already showed that second notice before 2.1.332.